**Q: How do I stop Claude Duet from digging through my old conversations? Can't find a Duet toggle for it.**

The control you want is the one Claude already uses. In the Claude Duet research preview, past-chat search follows the **Search and reference chats** setting, which Claude Duet shares with Claude. Open **Settings > Your Claude** and switch **Search and reference chats** off. If your account shows the older Settings layout, the same switch is under **Settings > Memory**. Once it's off, Claude Duet no longer searches your past chats for context from earlier work.